An innovation director at a law firm is planning ahead and asks where the firm's legal AI vendor intended to take its use of Anthropic's models next. For Harvey, Anthropic's case study records the plans as they stood when it was written. Harvey planned to expand Claude's role in areas where deep reasoning matters most. The company was particularly excited about the growing interplay between models and agents, especially in products like Harvey Workflows, where a Harvey agent guides a user through a complex legal task. Niko Grupen, Harvey's Head of Applied AI, said, "This ecosystem of models and their instruction-following capabilities become really important as we innovate." He added, "We're optimistic about how we can evolve and grow together." These statements describe intentions, not delivered features.